A solo general counsel has just explained out loud, for the first time, who signs off on what at her company, and she realizes that none of it exists in a form colleagues can read. The cold-start interview skill of the corporate-legal plugin, in Anthropic's anthropics/claude-for-legal repository, covers this case. If the user did not upload a delegation of authority, a document setting out approval levels and escalation points, the skill tells Claude to make an offer at the end of Part 1, the company profile: "Want me to write your escalation and authority lines up as a standalone delegation-of-authority note you can share and maintain? Same content I just captured, in a format you can circulate." The note uses what she already said in the interview, and she decides whether to accept.